Section 8.2, Safety and Other Assessments, of the clinical trial protocol template in the anthropics/healthcare clinical-trial-protocol skill lists ten kinds of procedures a protocol may describe, as applicable:

1. Physical examination
2. Vital signs
3. Electrocardiograms (EKGs)
4. Radiographic or other imaging assessments
5. Biological specimen collection and laboratory evaluations
6. Special assays or procedures
7. Counseling procedures, including dietary or activity considerations
8. Assessment of study intervention adherence
9. Questionnaires or other instruments for patient-reported outcomes, such as a daily diary
10. Assessment of adverse events